A genealogy research assistant normally runs on Claude Fable 5.2. During one long family-history session, a request was declined and `claude-opus-5`, a permitted fallback model for Claude Fable 5.2, answered it. The developer later wants that session back on Claude Fable 5.2 and worries that earlier reasoning will be lost.

Anthropic's general advice is to leave a conversation on whichever model answered. If it does return to the first model, though, Claude Fable 5.2 reads its own thinking blocks and also those that Claude Opus 5 produced. The opposite direction loses reasoning, since no permitted fallback model can read the thinking of the model that declined.

One exception applies: certain pairs of models work only on the cloud platforms named in Anthropic's Preserved thinking guide. The developer should check the pair against that list for the platform in use before counting on both sets of thinking.